**What order do I clean up Claude's partial output in before continuing it on another model?**

*I strip whitespace first, then filter blocks. Reviewer says that's backwards.*

The reviewer is right: whitespace goes last. When a fallback credit token (beta) can continue a refused response, edit `content` in this sequence before sending it back:

1. Leave out every client `tool_use` block that has no `tool_result`.
2. Leave out a `fallback` block from an earlier server-side fallback. To keep it in place, send a `server-side-fallback` beta, which the block needs.
3. If the last block is now `text`, strip its trailing whitespace.

You have no refusal message to filter out. In this case `content` holds only the model's output, and the explanation is in `stop_details.explanation`.